Wen, a site reliability engineer, wrote a rule to require two reviewers for the infrastructure folder, yet it never matches those files. Her Claude Approvals policy file, `.claude/approvals.yml`, lists the bare name `infra` under the rule's `paths` key. A bare `infra` matches no file in the folder, and adding a trailing slash doesn't help, because `infra/` is refused. Every file in the folder is `infra/**`.

```yaml
# under rules
  - purpose: "Infrastructure and Go changes take two people."
    paths: ["infra/**", "**/*.go"]
    verdict: { claude: comments, seats: 2 }
```

The wildcards in `paths` work like this. `*` matches any characters within one folder. `**` matches any number of folders, dot folders too, and has to be a whole segment, as in `**/*.go`. `{a,b}` matches alternatives, `[ab]` matches one character of a set, and `?` matches any one character. Each pattern goes in double quotes.